**Credits were added, but the Claude Tag thread is still quiet**

A finance admin, Grace, bought usage credits in claude.ai after a colleague's task in Slack stopped with "This request needs usage credits that aren't available and I couldn't finish this turn." Twenty minutes later, the colleague reports that Claude still hasn't posted anything and asks whether the purchase failed.

Silence at this point is expected. Adding usage credits doesn't restart stopped work on its own in Claude Tag, the Claude app for Slack channels and DMs. Someone has to mention `@Claude` in the same thread where the turn stopped.

The colleague doesn't need to open a new thread or retype the background. The session is still there, and the retry continues with the thread's conversation and context. A short reply such as "`@Claude` credits are added, please continue" triggers the retry.